The `prompt-audit` subcommand of `/claude-api` audits the prompt surface of a Claude API project and nothing else. The prompt surface consists of prompts, skills and tool descriptions. Its scope is narrower than that of `cost-optimize`, the holistic cost pass over request shape, caching, loop structure, output, batching, effort and model. The `cost-optimize` workflow runs the same audit as one sub-lever of input hygiene.